**Totaling an Agent SDK streaming call that was cleared along the way**

Suppose an app sends `/clear` twice during one streaming input `query()` call in the Claude Agent SDK, a call in which each user turn emits a result message. Because the running total restarts at each reset, the estimated cost of the call is the sum of three `total_cost_usd` values: the result just before the first `/clear`, the result just before the second, and the final result. The remaining results, the `/clear` turns' own among them, are left out because later results supersede them. The figure suits approximate budgeting, not billing end users.